**Why is the Verification Portal asking about PHI during Enterprise Frontier Safeguards signup? And what if it never asks?**

Access to Enterprise Frontier Safeguards (EFS, in beta) on Claude Platform on AWS has two conditions: you accept the terms, and Anthropic has a record that your organization doesn't process protected health information (PHI). If the portal asks, follow its prompts. If it doesn't, ask your Anthropic account team to add the record.

That record rules out HIPAA readiness for the organization, so consider it before confirming. There's also an exception: a company with both a Business Associate Agreement and Legacy Zero Data Retention shouldn't confirm that its current organization is free of PHI, and should use EFS in a new organization.